An on-call engineer is tired of incidents that drag on for hours and wants numbers before suggesting an AI-assisted operations service to his manager. Anthropic's Caylent case study gives two figures for Accelerate for Agentic Cloud Operations, Caylent's managed services offering. There, Claude running on Amazon Bedrock AgentCore expedited 70% of remediation work, and it cut mean time to resolution, the average time taken to fix a problem, by 40%. These are results reported for Caylent's own offering in the case study. The offering extends Caylent Accelerate, the agentic system Caylent originally built for migrations, into cloud operations. The engineer can cite both figures exactly: 70% of remediation work expedited and a 40% reduction in mean time to resolution.